Asked what share of a client's money is meant to sit in private funds, a senior advisor answers from memory. His associate, who is preparing the meeting document, wonders whether that number is solid enough to print.

In Claude for Financial Advisors, Anthropic's plugin for Claude Cowork, the `alts-brief` skill sets an order for finding the IPS (investment policy statement) or model target allocation to alternatives. Claude is told to check the connected portfolio platform first and, if it exposes target allocations or IPS bands, to use them and cite the platform. Not every platform surfaces targets even when it holds them, so if nothing comes back, Claude asks the advisor or accepts a pasted IPS. The brief must say which of the two supplied the number, since a target recalled from memory carries different weight than one read from the system of record.